# Batch actions compared with parallel tool use

On the wire, a browser use turn with several calls looks like parallel tool use: one assistant message holding multiple `tool_use` blocks. The handling differs. With the browser use tool (`browser_toolset_20260801`), such a turn is a batch action, and the executor, the application code that operates the browser, runs its blocks in the order they appear rather than concurrently.

The reason is dependence. In a `left_click`, `type`, `key` sequence, the typing belongs in the field that the click selected, and the key press submits what was typed. A turn may also hold just one block, so the executor loops over all of `response.content` without assuming a count. When the response is streamed, each member's `input` comes whole in a single `input_json_delta`, yet the batch should still start only after the turn has finished.

Failure handling follows from the same dependence. The later actions were planned on the assumption that the earlier ones worked, so the first failure stops execution. If the click fails, the three answers are:

| Block | Executed? | `is_error` | Content |
|---|---|---|---|
| `left_click` | Attempted, failed | `true` | Text describing the failure |
| `type` | No | `true` | `Not executed: an earlier action in this turn failed.` |
| `key` | No | `true` | `Not executed: an earlier action in this turn failed.` |

Skipping an action never means skipping its answer. The next `user` message needs one `tool_result` for every `tool_use` block, tied to it by `tool_use_id` and repeating the block's `toolset_name`. Leave any of the three out and the API rejects the request.